# Worked example: comparing suppliers with Claude's built-in browser

Marta needs delivery times from three suppliers. She uses Claude Desktop, where her default is the built-in browser, a browser that Claude operates in a panel beside the conversation.

**Starting.** She does not launch anything. She types her request in Claude Desktop:

> *Compare delivery times on these three suppliers' sites and put them in a table.*

The built-in browser opens for her, and Claude starts visiting the sites.

**During the work.** For a minute she follows along in the side panel. She selects a link in the conversation, and it opens in that same panel. Then she turns to other work, since watching is optional. She could also keep steering the task from Claude on the web or from her phone. The finished table appears in the conversation.

**A different browser for one task.** Next she wants a summary of a report that is open in her own Chrome. She has since installed Claude in Chrome, the extension that lets Claude work there, so she names it:

> *Use Claude in Chrome to summarize the report I have open.*

Naming a browser applies to that single task. Had Claude in Chrome been unavailable, Claude would have told her and asked before switching. A request that names no browser is handled differently: Claude continues with whichever browser is available.

**From her phone.** Later, away from her desk, Marta starts another supplier comparison from her phone. With the built-in browser as her preferred browser, this works only because she left Claude Desktop open and online on her computer.